An escape-room company uses Claude to give players hints. The system prompt says never to reveal a solution outright, but the eval's scoring rubric awards a pass only when the reply contains the lock code. The developer reads the failed replies and thinks they are good hints.

When a stalled `/claude-api hillclimb` loop (analyze failures, change the app, rerun the eval) has its remaining failures sorted by root cause, these cases are labelled grader disagreement. The label has two tells: the output looks correct to the reader while the grader marks it wrong, or the prompt and the rubric ask for different things. Both appear here. Another round of prompt content is the wrong repair; the grader is what gets fixed. Afterwards every variant is re-graded in place from stored outputs, with old and new grades compared before overwriting to see whether the variant ranking changed.